**What the Zoom plugin's `connection-change` handler does**

The `connection-change` example in the Zoom plugin's guide to the Zoom Video SDK for Web switches on the payload's `state`. On `'Reconnecting'` it shows a reconnecting UI, and on `'Fail'` it logs an error. On `'Closed'` it calls `handleDisconnect`, which runs cleanup and displays a disconnect message with the reason. Reasons include `'ended by host'`, `'kicked by host'` and `'session ended'`.

```javascript
client.on('connection-change', (payload) => {
  const { state, reason } = payload;

  switch (state) {
    case 'Reconnecting':
      showReconnectingUI();
      break;
    case 'Closed':
      handleDisconnect(reason);
      break;
    case 'Fail':
      console.error('Connection failed', reason);
      break;
  }
});

function handleDisconnect(reason) {
  cleanup();
  showDisconnectMessage(reason);
}
```